**Claude Code hides some of its startup notices. Is there a key to reveal them?**

Press Ctrl+O. That shortcut for showing hidden startup notices was added in Claude Code 2.1.326, released on November 16, 2026. It is worth pressing when you launch a session and suspect that a notice was tucked away, for instance after you changed your configuration or command-line flags and want to see what Claude Code reported while starting. If Ctrl+O doesn't bring up hidden notices for you, run `claude --version` and confirm that the installed version is 2.1.326 or later.